The running cost tally for tuning a Claude-powered lecture-notes generator comes out lower than the bill. Its developer has been adding up only the attempts that finished, and a good number crashed partway through.

Failed attempts can carry billed usage too. In eval hill-climbing, the cycle of changing a Claude app and re-running a fixed eval, cumulative spend has two parts: the usage recomputed from the `results.jsonl` files, plus the billed usage on any failed attempts logged in `errors.jsonl`. Her tally was missing the second part.

Cost is a guardrail in her project, with a budget ceiling agreed before the loop began. Under that condition, she recomputes the total from both kinds of file every round and compares it with the ceiling. If the next round would push spending past the limit, she asks for approval before running it.